Copying from an older connector's settings, a junior administrator at a furniture manufacturer reaches the client identifier line. The new connector is meant to sign in under Anthropic's identity, and he has been searching the company's identity portal for a value to paste.

There is nothing to find. In Claude Desktop on 3P, a `managedMcpServers` entry describes one MCP server in the managed configuration. When its `oauth.mode` is `hosted`, shown in the in-app configuration window as "Anthropic-hosted client identity (requires Claude.ai sign-in)", the administrator must not set `oauth.clientId`. Claude.ai fills it in with the URL of Anthropic's hosted client-metadata document. He deletes the copied line and keeps the explicit mode and the required issuer list:

```json
"oauth": {
  "mode": "hosted",
  "authorizationServer": ["<issuer-url>"]
}
```

Supplying a `clientId` belongs to the other option, Bring your own client.